**Q: I'm new to connectors in Claude. What are the steps to get a receipt from my chat into a folder in another app?**

You'd use file transfers with connectors, which is in beta and needs an app whose developer has added file support. It's rolling out gradually on Pro, Max, and Ultra, and an owner must turn it on for Team and Enterprise.

1. Connect the app from the connectors directory.
2. Drag in or attach the file, or tell Claude which file to send. A file Claude made works too.
3. Say where it goes, for example, "Put this in my Receipts folder."
4. If Claude asks for approval, check both the file and the app before you allow it.